**Getting a CA and proxy certificate into `data/` with a token**

A certificate authority (CA) and the proxy's server certificate end up in `data/` when setup runs for a Claude Enterprise MCP tunnel on Docker Compose; any CA found there is retained, and the log closes with `init completed successfully`. For a run that requires a token, or one that follows a newly issued setup token, work on the first host from the deployment directory and paste the token when asked.

```bash
(
  printf 'Setup token: '; read -rs API_TOKEN; echo
  export API_TOKEN
  docker compose run --rm -T -e API_TOKEN setup </dev/null
)
```

The variable carrying it into the container is `API_TOKEN`.